**Can Claude Duet for Mac manage my calendar and reminders without checking with me each time?**

Partly. Calendar and Reminders are available on Pro, Max, and Ultra plans in the United States. After you allow it, Claude can read, add, change, and delete events and reminders on your Mac. Choose whether it asks first in Settings > This Mac.

Even with Always selected, Claude still asks before:

- Deleting
- Changing more than five items at once
- Changing an event with invitees
- Changing a whole repeating series

Claude can also ask when the chat isn't on screen, such as for a message from your phone.